Lena, an account manager at an analytics vendor, gets an upset call about exports coming out incomplete. Her instinct is to send it to the developers at once, though she is not sure it belongs there.

When she runs the customer-escalation skill from Anthropic's customer-support plugin, its first step addresses that doubt. The skill tells Claude to parse her input and determine five things: what's broken or needed, who's affected (specific customers, a segment, or all users), how long the issue has lasted and the customer has waited, what's been tried, and why it should be escalated now. Claude then checks the skill's "When to Escalate vs. Handle in Support" criteria to confirm that escalation is warranted. Under those criteria, an issue with a documented solution or known workaround stays in support.